In Anthropic's Verification Portal, where organizations request Anthropic's programs, the words "Account limit reached" mean that the allowance for linked cloud accounts is used up. A linked cloud account is one that you've proved you administer so that programs can apply where you use Claude. By default the allowance is 10 accounts on each cloud. Organizations that are linked together in the portal don't get 10 apiece; they share the same limit.